Deployment run records exist because a scheduled deployment in Claude Managed Agents (beta), which starts agent sessions on a cron schedule, can fail to trigger. Causes include an archived `environment` resource and rate-limited session creation. One record is generated for each attempt, whether it succeeds or fails, and this lets you follow outcomes independently of the session lifecycle.